**Q: I assume the per-user activity data in Claude's organization Analytics API can be grouped by product, like skill activity can. Is that right?**

No. In the Claude platform's beta organization Analytics API, the type that defines how user activity can be grouped, `BetaAnalyticsUserGroupBy`, has a single value: `"rbac_group_id"`. Skill activity is different, since `BetaAnalyticsSkillGroupBy` accepts `"product"`, `"rbac_group_id"` or `"user_id"`.

The endpoint for per-user data is List User Activity:

```
GET /v1/organizations/analytics/users
```

It returns per-user activity for a given day, and the results use cursor-based pagination. The only grouping dimension listed for that user activity is `"rbac_group_id"`.